Months ago, a cinema chain's developer hard-coded access for the showtime-planning plugin. Now she wants it to follow whatever the rest of its collection does, and she needs to know where its current value comes from.

The Claude Enterprise Plugins API reports this on the plugin object. `organization_installation_preference` is the organization-wide installation value for an organization-owned plugin, resolved in order: the plugin's own organization-wide setting, then its marketplace's default, then `not_available`. While the value comes from the marketplace default, the object shows `organization_installation_preference_inherited: true`.

Setting the organization-wide value, as she did, stops the plugin from inheriting. Removing that setting returns the plugin to the marketplace default:

```
DELETE /v1/organizations/plugins/{plugin_id}/installation_settings/{target}
```

She should look at the marketplace's `default_installation_preference` first, because with no default set the plugin falls to `not_available` and is hidden.